**Add from GitHub: hidden somewhere now, or removed?**

It isn't hidden. Add from GitHub is not supported in the new Claude experience, the version in which Claude Cowork and chat are merged into a single entry point. It is one of the current limitations of that experience.

The merged experience is rolling out in stages on Pro, Max, and Ultra plans across web, desktop, and mobile, and it's available on Team and Enterprise plans where Chat and Cowork unified is turned on. On Pro, Max, and Ultra, you can't switch back to separate "Chat" and "Cowork" options once your account has moved over.